**Review notes: four proposed alert rules for Security posture events**

A security team drafted four rules over `org_security_control_attestation_updated` activities from the Compliance API Activity Feed. These activities track attestations, the values that an organization records for controls on the Security posture page.

**Rule 1: alert on every `changed` activity, because the value moved.** This needs a guard. Of the listed `action` values, `changed` means a save with another value and `renewed` means a save with the same value; `attested`, `cleared` and `lapsed` cover a record for a control that had none, a person's clear and an automatic end. However, a `changed` activity created on or before October 23, 2026 (UTC) can also stand for a same-value save. Comparing `status` with `previous_status` filters those out, because the two are equal.

**Rule 2: open a ticket when the feed reports that an end date arrived.** Rejected. Some end dates pass with no activity, so the ticket must not wait for one.

**Rule 3: treat an attestation as valid until a `lapsed` activity appears.** Rejected. Attestations of manual controls never get `lapsed`, and some changes that could end an attestation produce none.

**Rule 4: alert when the Security posture page is disabled.** Rejected as a dependable signal, since the feed does not record each time the page is turned off or on.

Rules 2 to 4 all read meaning into a missing activity. The feed never backfills changes from periods when the Compliance API was off, or from before it began recording these activities for the organization, and rarely it misses a change of any kind. The reviewers pointed the team to the Security posture results endpoint for current results, with the caveat that it can omit a control that an activity names.